A partial answer followed by "[Reply cut off at the max_tokens limit]" is how the chatbot in the Python "Build an MCP client" tutorial reports an incomplete reply from `claude-haiku-5-5`. This Model Context Protocol client, built on MCP Python SDK 2.4.0 or higher, displays the text it received, ends the loop in `process_query`, and keeps the unfinished reply out of the conversation history. The condition it tests on the Messages API response is:

```python
response.stop_reason == "max_tokens"
```